**There's a vault listed in my Create session dialog that my tunneled MCP server doesn't use. Harmless to leave it? And what's a quick smoke test afterward?**

Remove it. Before creating a Claude Managed Agents session in the Claude Console, clear out any vault under **Credential vaults** that the session doesn't need. If one stays, for example the vault holding your MCP server's credential, select the checkbox confirming that you are authorized to use it. Then click **Create session**. To test, ask the agent to use one of the MCP server's tools. A tool call followed by its result shows that the path through the MCP tunnel works. The tunnel feature is in research preview on Claude Platform.